**Calling a tool name the Zoom MCP endpoint doesn't expose**

Sometimes a call names a tool that the currently active Zoom MCP server does not offer. Recovery starts with discovery: running `tools/list` again shows the current tool names for that endpoint, and those are the names to use. In the Zoom plugin's `zoom-mcp` skill, published in Anthropic's knowledge-work-plugins repository, this situation is listed under the code `-32602 Can not found tool`.